**Handing off a half-finished Inference hooks setup: endpoint saved, nothing else touched. What state is every setting in?**

A freshly saved endpoint in Claude Enterprise's Inference hooks starts like this:

- **Mode:** **Allow the request**, which lets requests proceed uninspected when the AI security server can't deliver a verdict
- **Prompt verdict timeout (ms):** 5,000ms
- **Check prompts and tool calls:** on
- **Validate tool calls:** on
- **Check files** (beta): off
- **Send file content:** off

The two switches that are on aren't sending anything yet. **Enforce verdicts** is the main control, and until someone turns it on, none of these checks reaches your server. Whoever takes over should review **Mode** first, since the default fails open.